A gateway operator at a consulting firm exposes models to Claude Code under in-house names and bills one of them, `client-projects`, at its own rate. She wants the spend figures for that name to differ without touching any other model's prices.

She adds a row for it under `overrides` in `modelPricing`, a managed-only setting in Claude Code v2.1.242 or later. The example rates are USD per million tokens:

```json
{
  "modelPricing": {
    "overrides": {
      "client-projects": {
        "input": 2.7,
        "output": 13,
        "cacheRead": 0.27,
        "cacheWrite": 3.4
      }
    }
  }
}
```

A key that isn't a built-in model's ID, such as this gateway model alias, applies to that one ID only. When a model ID matches a key exactly and also falls under a row keyed by a built-in model's ID, such as `claude-sonnet-4-6`, Claude Code uses the exact match.